FlitIQ is described in its Claude marketplace listing as "an FMCSA carrier intelligence tool used by brokers, shippers, and 3PLs to vet motor carriers before they book a load." The listing names three kinds of users and places the check at a specific moment, which is before the load is booked with the carrier.